**Q: IT emailed to say they've deployed Claude for PowerPoint to everyone. Where do I actually turn it on? My colleague on Windows found it, but my Mac menus look different.**

The location depends on the platform. After an admin has deployed Claude for PowerPoint through the Microsoft 365 Admin Center, Mac users activate the Claude add-in from Tools, Add-ins, while Windows users find it under Home, Add-ins. Once it's active, sign in and you can start working. Should it be absent from that menu, ask IT whether "Let users access the Office Store" is disabled, because admin-deployed add-ins may not appear for users in that case.